**Q: `TUNNEL_ID` is commented out in the export block for the Claude Platform MCP tunnel Compose install. Typo?**

It is commented out deliberately, because that variable decides what the setup component does. With `TUNNEL_ID` unset, the setup component creates a tunnel for you. With it set to a `tnl_...` ID recorded from the Claude Console, setup attaches to that existing tunnel.

```bash
# export TUNNEL_ID=tnl_...   # set to attach to an existing tunnel
docker compose run --rm setup
```

Automatic creation belongs only to programmatic access, the path where setup authenticates through Workload Identity Federation. The manual path offers no equivalent, since manual provisioning always begins with a tunnel created in the Console. MCP tunnels on Claude Platform are a research preview feature.